Manual review by the project's owner has a limited role in the `/claude-api cost-optimize` workflow. When it is the only quality check available, it gates free wins, the Claude API cost changes that lower spend without lowering output quality, such as prompt caching. It never clears a tradeoff lever, which exchanges cost for intelligence, for example a change of effort or of model. Those levers need an eval before they are applied.